**When "is this feature finished?" has no answer**

Three sessions into a podcast-hosting backend, Claude and its developer disagree about whether RSS generation works. Nothing written down settles it, because tests were postponed until the end.

For work that spans multiple context windows, ask Claude to create tests before it starts the implementation and to keep track of them in a structured format, for example a file called `tests.json`. Anthropic's guidance for current Claude models says this improves the long-term ability to iterate, so a later session can look up which tests pass and which still need work.

Pair the file with a reminder that the tests matter. The suggested wording is:

```text
It is unacceptable to remove or edit tests because this could lead to missing or buggy functionality.
```

The podcast developer puts both instructions in the prompt and has Claude write the feed tests before any feed code.